Colors and arrows let a developer follow what a macOS computer-use agent is doing as it happens. A cyan line like `→ computer({"action": "screenshot"})` marks a tool call from the model, and a yellow line like `← computer: [image 105KB]` reports the result after the tool has run on the real machine, whether that was a screenshot, a mouse move, typing or an app launch. Dim gray text is the model's thinking, and normal weight is its assistant text. This live terminal stream comes from the agent loop of Anthropic's computer-use-best-practices quickstart in the claude-quickstarts repository.